Logs from a museum's exhibit-guide chatbot show one odd round among many: Claude's reply was marked as wanting a function run, the Go code found nothing to run, and it still added a blank turn from the user to the conversation.

This case is rare but possible on the Claude Messages API. A response can have a `tool_use` stop reason while containing no tool call. Checking `resp.StopReason` against `anthropic.StopReasonToolUse` is therefore not enough to guarantee that any results exist.

In a manual tool-use loop with the Claude Go SDK, test the collected results before appending them. If the slice is empty, break out of the loop rather than send an empty user message.

```go
// toolResults is a []anthropic.ContentBlockParamUnion,
// filled while looping over resp.Content
if len(toolResults) == 0 {
    break
}
messages = append(messages, anthropic.NewUserMessage(toolResults...))
```